Creative work produces value of three kinds, namely Creative Expression, Human Connection, and Distinctiveness, and these dimensions interact with one another. Examining them, along with the link between authenticity and a work's value, is the job of the first analytical tool in Claude Academy's "AI Fluency for creative work", which the course calls the Creative Value Lens.